**Q: I installed the `cma-sandboxes` Helm chart on GKE and the warm pool shows 0 ready. A colleague on EKS sees 2. Did I break something?**

No, that is expected. The chart runs Claude Managed Agents self-hosted sandboxes on Kubernetes, and its warm pool, a set of pods kept ready in advance, depends on the controller. On the upstream Agent Sandbox controller, which EKS and other clusters use, the pool keeps 2 pods ready by default (`sandbox.warmPoolSize`). On the GKE add-on the pool is empty, and each session's sandbox is created when its first work item arrives. That took about eight seconds from creation to a running pod on a GKE Sandbox node with the image already pulled.

```sh
kubectl -n cma get sandboxwarmpool cma-sandbox   # READY should reach 2 (stays 0 on GKE)
```